**What to put in memory before project work begins**

A progress log, a feature checklist and a pointer to the project's startup or initialization script, if it needs one, should be in memory ahead of any substantive work on a multisession software project. The checklist fixes the scope, while the log records finished work and upcoming steps. All of these are stored as memory files through the Claude API's memory tool, which persists them between agent sessions. The first session creates them, and in the multisession software development pattern it is called the initializer session.